Letting 2-3 voice attributes lead for a given content type is the fix for a common error in brand writing: turning up all of a brand's personality traits to full strength at once. An enterprise proposal, for example, might lead with Data-driven, Confident and Innovative. "Not every attribute needs to shine in every sentence" is how the point is put by the brand-voice-enforcement skill, part of Tribe AI's Brand Voice plugin for Claude Cowork.